**Q: Tab in Claude Desktop's built-in browser went blank white while I was filling in a form. Is my text gone?**

It may come back, depending on your version and the form. Claude Desktop v20.10192.0 (2026-12-29) improved how the built-in browser handled pages that crash. More tabs said that the page had crashed instead of staying white, and pressing Reload then brought back what you had typed in many forms.

Note the limits in that wording: it covered more tabs and many forms, and it didn't promise all of them. On v20.10192.0 or its update v20.10192.1, Reload is the step to try after a crash notice, and you should look over the fields afterward to see what was restored.